**Merging several pages of a Compliance API local session transcript here. Concatenate them, or sort the lot by timestamp to be safe?**

Concatenate them in the order you received them. Sorting on `created_at` is the riskier choice, because all messages reconstructed from one inference call carry that call's timestamp. A user prompt and the assistant reply to it can both read `2026-07-09T14:02:11Z`, and the timestamp cannot say which came first. Record each message's position as you page, as in this Python snippet where `pages` holds the parsed responses:

```python
ordered = [m for page in pages for m in page["data"]]
rows = [(seq, m["id"]) for seq, m in enumerate(ordered)]
```

A message's `id` stays stable for as long as its turn is retained.